On her last day, an intern at a comics publisher kicked off an agent to translate a back catalog. That evening an administrator revoked her Google Cloud access, yet translated pages kept arriving overnight, and the team suspected a permissions bug.

This is expected behavior for Claude Managed Agents on Claude Models on Google Cloud (Anthropic managed), the Anthropic-run Claude API reached through a Google Cloud project. Access is checked when a session or a deployment is created, not while it runs. The intern had access when she created the session, so revoking it afterward doesn't stop that session.

Halting the work takes a direct action. The team sends the session a `user.interrupt` event, sends no `user.message` event after it, and waits for the status to become `idle`. The session can then be archived or deleted if it's no longer needed.